**Why does the Go refresh sample write to my secret store *before* it calls the token endpoint? Looks like a wasted write.**

That write guards against crashes. Anthropic's full refresh sample for Linked billing (Claude Platform OAuth, beta) marks the stored tokens `OnHold` before the refresh token leaves the process, so a crash can't lead to a second send. The flag is also `OnHold` in C#, `on_hold` in Python, and `onHold` in TypeScript, Java and PHP. A replaced token that reaches `auth.claude.com` after 30 seconds ends the customer's connection.

The sample also holds a lock for each customer, from reading the stored tokens until the new ones are stored. That lock doesn't reach other replicas, so you must add one that all of them share.